### "Indirect" prompt injection, in plain words?

"I keep seeing this term while reading about async tools on the Claude Messages API. Only our own staff type to the agent, so who would be injecting anything?"

The attacker doesn't have to type to your agent. Indirect prompt injection means that someone embeds instructions meant to redirect Claude in text that reaches it through tool output from a source outside your control. Examples are a ticket, an email, a build log or a fetched page. If your agent has a tool that reads customer tickets, whoever can influence a ticket might plant instructions there. This can happen with any tool. Async tools, which deliver a slow call's result later, also raise the chance of fake text passing for that result.